A deployment script for a greenhouse-monitoring dashboard has a comment at the top: "paste agent ID here." Each time a teammate sets the project up, they ask around for the right value. The project already keeps its Claude Managed Agents resources as files and runs `ant apply`, the `ant` CLI command for managing those resources as code.

The value they need is in `claude-lock.json`. After `ant apply`, that file holds the IDs of the applied resources. Every entry under `resources` is named after the file it came from, such as `./agents/summarizer.md`, and carries an `id`. The teammate finds the entry whose name matches the agent's file, reads its `id`, and does the same for the environment. Those two values go to `--agent` and `--environment-id` in `ant beta:sessions create`.